The Zoom plugin, a partner-built Claude plugin for planning, building and debugging Zoom integrations, includes a versioning reference for the Zoom iOS Meeting SDK. The first of its compatibility practices reads: "Pin exact SDK package release." An iOS project following this recommendation fixes its Meeting SDK dependency to one exact package release. The reference sits in Anthropic's knowledge-work-plugins repository, inside the plugin's Meeting SDK skill.